**Claude Code or Cowork on a person's own computer**

Claude Code or Cowork running on a person's own computer doesn't always have its usage reported under a project. If the usage is for a project that the person can't open, some of it goes to rows with no project ID in a Usage and Cost Analytics API report grouped by project and project tag. The project might be deleted, outside your organization, or someone else's private project. These reports are in beta and use the header `analytics-usage-cost-2026-08-24`.